**`repository_url` and `ref`**

`repository_url` and `ref` are the two JSON body fields of `validate_repository`, the Claude Enterprise Plugins API endpoint that checks marketplace content in a GitHub repository. The first is mandatory and must be the `https://` URL of a public repository on github.com. The second is optional and holds a branch name or a full commit SHA of 40 characters. Omitting `ref`, or sending `null`, selects the branch a synchronization would read, which is usually the repository's default branch. In the Python SDK:

```python
client = anthropic.Anthropic()

report = client.organization.plugin_marketplaces.validate_repository(
    repository_url="https://github.com/example-org/claude-plugins",
    ref="release-candidate",
)
```